A budgeting analyst at a hospital supplier combines Claude spending figures with activity figures and has drafted a translation table between two sets of product labels. The table turns out to be unnecessary.

The `product` values in Claude organization analytics rows are the canonical Cost & Usage product names. There are five: `chat`, `claude_code`, `cowork`, `office_agent` and `chat_cowork_unified`. The last stands for Chat and Cowork unified, meaning Cowork's features inside claude.ai chat. When a row's product is `office_agent`, its per-surface breakdown is found in that row's `office_metrics`.

Not every endpoint returns all five names. Get Plugin Usage (`GET /v1/organizations/analytics/plugins`) returns only `cowork`, `claude_code` and `chat_cowork_unified`, and includes `product` only when the request grouped by `product`. She keeps one shared list of five labels and expects a subset from that endpoint.